# Questions about early-2026 releases of the Anthropic Go SDK

**Which version of anthropic-sdk-go first supported Claude Managed Agents?**
Version 1.33.0 did, on 2026-04-08.

**Did the advisor tool ship in that release?**
It shipped one day later. Version 1.34.0 (2026-04-09) added the advisor tool as a beta.

**When did Go message responses gain structured `stop_details`?**
That field was added in 1.29.0, released 2026-04-01.

**What changed for Amazon Bedrock users?**
Version 1.32.0 (2026-04-07) introduced the `AnthropicBedrockMantle` client. An earlier Bedrock change, from 1.17.0 on 2025-11-05, had re-routed beta headers through the request body.

**Was there anything for Vertex?**
Support for the US multi-region endpoint was added in 1.30.0 on 2026-04-03. It joined the global region endpoint, which the Go SDK had supported since 1.5.0 (2025-07-03).

**Did adaptive thinking, fast mode and the thinking display setting arrive together?**
They came in three different releases. Adaptive thinking was released with Claude Opus 4.6 in 1.21.0 (2026-02-05). Fast mode was enabled for `claude-opus-4-6` in 1.22.0 (2026-02-07). The thinking display setting reached general availability in 1.27.0 (2026-03-16).

**A project is on 1.27.0. Which of these features does it lack?**
It has the Claude Opus 4.6 release, adaptive thinking, fast mode in `claude-opus-4-6`, the generally available thinking display setting and the Vertex global region endpoint. It lacks the April additions: `stop_details`, the Vertex US multi-region endpoint, `AnthropicBedrockMantle`, Claude Managed Agents and the beta advisor tool. Version 1.34.0 is the first to follow all of them.